**Zoom Cobrowse SDK features**

The `zoom-cobrowse-sdk` skill in the partner-built Zoom plugin for Claude (GitHub repository anthropics/knowledge-work-plugins) provides examples for these Zoom Cobrowse SDK features:

- Annotation tools offer drawing, highlighting and a vanishing pen.
- Privacy masking hides sensitive fields selected with CSS selectors.
- Remote assist lets the agent scroll the customer's page.
- Multi-tab persistence keeps the session going across browser tabs.
- Auto-reconnection recovers the session after a page refresh.
- BYOP (Bring Your Own PIN) allows custom PINs with npm integration.